**Q: Limits on `headers_wo` for `anthropic_beta_telemetry_destination`? Count, length, characters.**

In the Anthropic Terraform provider, `headers_wo` is the write-only map of request headers that the API sends with every delivery to an OpenTelemetry destination. The map holds at most 20 headers.

Each name is at most 128 characters, and two names can't differ only in case, so `authorization` and `Authorization` cannot both appear. Each value must be printable ASCII, at most 4,096 characters, and can't begin or end with a space. A total limit applies as well: names and values together are at most 16,384 bytes. That total can be exceeded even when every single header fits its own limits, since four values of 4,096 characters already take all 16,384 bytes before any names are counted.